By default, listing the threads of a Claude Managed Agents (beta) session returns them all, whatever their status. When only some statuses matter, such as `running` alone or `running` together with `idle`, narrow the request with the `statuses[]` parameter. Multiple statuses are given by including the parameter more than once:

```
?statuses[]=running&statuses[]=idle
```